**Q: How much should a job post say about my company? We just hit a big growth number and I'm wondering whether mentioning it comes off as bragging.**

Mention it once. The job-post-builder skill in Anthropic's Small Business plugin relies on a reference file, the Job Post Structure Guide, which sets the About the Company section at 3–4 sentences that are brief, honest and specific. Those sentences should cover what the company does, whom it serves and why that matters, and they should avoid buzzwords. If the company has a notable milestone, such as funding, a growth rate or customer names, the guide says one sentence about it in this section earns trust. Your growth number is that kind of milestone.